Anthropic's published outbound IP range is what an MCP server developer allowlists when a firewall, web application firewall (WAF), or CDN blocks a Claude connector. Adding the range to the WAF or CDN configuration lets the connector's requests through to the application. The current range is listed on Anthropic's IP address reference page. As an alternative to allowlisting, the developer can exempt the server's MCP and OAuth paths from the blocking rule.